**Validating public key** is the Keycloak identity provider field that holds the key set of a self-hosted Claude Managed Agents deployment. The administrator pastes the key set there and turns **Use JWKS URL** off. Both settings belong to the provider that represents the deployment in the realm, which is of the **JWT Authorization Grant** type and is configured with the deployment's issuer URL so that Keycloak can accept the deployment's workload authorization grants.